**Help desk runbook: "My request was blocked" under Inference hooks**

Use this runbook in a Claude Enterprise organization that has Inference hooks turned on. With that feature, which is limited to Claude Enterprise, your company's AI security server inspects each governed request and answers Anthropic with an allow or deny verdict.

1. **Ask what the user saw.** The message shown to a blocked user is the `deny_reason` text that your own server returned. It is cut off at 500 characters, so a message that stops mid-sentence may simply have been longer than that.

2. **Find the denial in the Activity Feed.** Anthropic logs every denial from your server as a compliance activity named `inference_hooks_request_denied`. The activity includes the `reference_id` that your server sent back with that verdict.

3. **Look up your server's decision.** Copy the `reference_id` from the activity and search your server's verdict store for the record holding the same value. That record is the decision behind the block.

4. **If the search returns nothing,** check what the server saves. The `reference_id` originates with your server, and a production server should store it next to every verdict it returns. Without that stored value, you have nothing to join the feed entry to. File a ticket with the team that owns the server.

5. **If the block wasn't a denial,** consider a webhook failure, such as a timeout, a non-200 status or an unreachable endpoint. A webhook failure never turns into a deny. The organization's failure handling setting decides whether the affected request is blocked or goes ahead uninspected.